**How to style a container and a card in an MCP App with Claude's tokens**

An MCP App is an interactive interface rendered within a Claude conversation. Its CSS can draw on style tokens from the host client so that the interface matches Claude. These steps cover the outer container and a card inside it.

**Step 1: Use the reference syntax.** Each token is a CSS custom property. In a stylesheet, prefix the token name with two dashes and wrap it in `var()`. The token `color-background-primary` becomes `var(--color-background-primary)`, and `border-radius-md` becomes `var(--border-radius-md)`.

**Step 2: Set the container.** Give the app's root element the primary background, the primary text color, and the medium text size with its matching line height:

```css
.my-app {
  background: var(--color-background-primary);
  color: var(--color-text-primary);
  font-size: var(--font-text-md-size);
  line-height: var(--font-text-md-line-height);
}
```

**Step 3: Add the card.** The card takes the secondary background, which differs from the container's primary one, and gets its outline from three border-related tokens:

```css
.card {
  background: var(--color-background-secondary);
  border-color: var(--color-border-primary);
  border-width: var(--border-width-regular);
  border-radius: var(--border-radius-md);
}
```

**Step 4: Check what the border resolves to.** `border-width-regular` is the only border width token that Claude provides to MCP Apps, and its value is `0.5px`. `border-radius-md` gives the card `8px` corners. The color comes from `color-border-primary`.

Both rules contain no literal hex codes or pixel values, because every property points at a host token.